**Architecture decision record: which reporting API a spend-tracking product should target**

*Context.* A software vendor is adding Claude spend tracking to its product. Its customers include Claude Console organizations, Claude Enterprise (claude.ai) organizations and teams on Claude Platform on AWS. Nothing has been built yet.

*Option A: the legacy Usage and Cost API.* It would serve the Console customers. Enterprise customers would be left out, since these endpoints aren't available to Claude Enterprise organizations. It's also the wrong choice for Claude Platform on AWS, where the Usage and Cost Analytics API is to be used in its place.

*Option B: the Usage and Cost Analytics API.* It's the API meant for new integrations, it has more grouping and filtering dimensions than the legacy API, and both Console and Enterprise organizations can call it.

*Decision.* Option B.

*Consequences.*

- The setup screen has to ask which Claude product the customer uses, because the credential differs. A Console customer supplies an Admin API key (`sk-ant-admin01-...`) or another Admin API credential. An Enterprise customer supplies an Analytics API key.
- Support staff shouldn't send an Enterprise parent organization to the Claude Console to find an Admin API key. Such organizations don't appear in the Console and carry no Admin API keys. The Analytics API key is the only path they have to usage and cost data.
- The Usage and Cost Analytics API is in beta, and the vendor records that status in its dependency notes.
- A Console customer that already runs an integration on the legacy Usage and Cost API has a migration path to the Usage and Cost Analytics API.